# Worked Example: One Transcribed Word from the Zoom SDK to the Console

This trace follows the word "café" through the Windows Meeting SDK captions example in the Zoom plugin (`anthropics/knowledge-work-plugins`). The word arrives in an `ILiveTranscriptionMessageInfo` object passed to `onLiveTranscriptionMsgInfoReceived`.

**Filtering.** The handler calls `GetMessageOperationType()`, which yields an `SDKLiveTranscriptionOperationType`. It goes on only for `SDK_LiveTranscription_OperationType_Complete`, so partial or streaming versions of the text are passed over.

**Reading.** `GetMessageContent()` supplies the text as `const zchar_t*`, which is copied into a `std::wstring` named `wstr`. `GetSpeakerID()` fills the `unsigned int` named `speakerId`.

**Encoding.** The helper `wstringToUtf8` runs this branch for every `wchar_t`:

```cpp
if (wchar < 0x80) {
    utf8Str += static_cast<char>(wchar);
} else if (wchar < 0x800) {
    utf8Str += static_cast<char>(0xC0 | ((wchar >> 6) & 0x1F));
    utf8Str += static_cast<char>(0x80 | (wchar & 0x3F));
} else {
    utf8Str += static_cast<char>(0xE0 | ((wchar >> 12) & 0x0F));
    utf8Str += static_cast<char>(0x80 | ((wchar >> 6) & 0x3F));
    utf8Str += static_cast<char>(0x80 | (wchar & 0x3F));
}
```

The letters c, a and f fall below 0x80 and take one byte each. The letter é is 0xE9, so it takes the two-byte branch and becomes 0xC3 0xA9, for five bytes in total. A value of 0x800 or more would take three bytes.

**Output.** The handler prints `[Transcription] café` and, provided the transcription callback is set, calls `m_onTranscription(wstr, speakerId)`.

In `onOriginalLanguageMsgReceived`, the same completeness test and conversion apply, but the line begins with `[Original]` and no callback follows.